# Worked example: predicting skill commands across directories in Claude Code

Suppose a repository and a sibling folder contain these skills:

```
project/.claude/skills/deploy/SKILL.md
project/.claude/skills/verify/SKILL.md
project/.claude/skills/release-notes/SKILL.md   (name: notes)
project/apps/web/.claude/skills/deploy/SKILL.md
cli/.claude/skills/verify/SKILL.md
```

You start Claude Code v2.1.309 or later from `project/` and add the sibling as an extra directory:

```bash
claude --add-dir ../cli
```

**Step 1: project skills.** The first two take their directory names, `/deploy` and `/verify`. The third has a frontmatter `name`, so the `/` menu shows `/notes` unless another command holds that name, and `/release-notes` invokes it as well.

**Step 2: the nested skill.** The `deploy` directory under `apps/web` clashes with the project's `deploy`. Claude Code resolves this by placing the subdirectory path, measured from the working directory, ahead of the skill directory name: `/apps/web:deploy`.

**Step 3: the added directory.** `../cli` sits outside the project, and its `verify` clashes with a project skill. The added directory's folder name becomes the prefix, giving `/cli:verify`. A clash with an enterprise skill, a personal skill, or a skill in a directory added earlier is treated the same way. This prefixing requires v2.1.309 or later.

**Variation: two added folders named `cli`.** Take a setup where no `verify` skill exists anywhere except one in each added directory:

```bash
claude --add-dir ../a/cli --add-dir ../b/cli
```

The skill in `../a/cli` gets the plain `/verify`. The one in `../b/cli` clashes with it, and because both folders share the name `cli`, its prefix begins with the parent folder: `/b/cli:verify`. This case also needs v2.1.309 or later.